**Does creating a message thread in the Go SDK make an API call? And do I need to learn a new set of parameters for it?**

Creating one makes no call. In the Anthropic Go SDK, `client.Beta.Messages.NewThread(...)` creates a message thread, a beta feature that keeps the conversation on the server so that each request sends only new messages. Nothing is sent until the first turn, for example your first `thread.Send`.

The parameters will be familiar: `NewThread` takes what `New` takes, such as `Model`, `MaxTokens` and `System`, wrapped in `anthropic.BetaMessageThreadCreateParams`. Because the constructor sends nothing, you assign its result directly, as in `thread := client.Beta.Messages.NewThread(...)`, and handle errors on the `Send` calls that follow.